`each_message` and `each_streaming` blocks are where a takeover of message history happens in the Ruby SDK's beta tool runner for the Claude API. A takeover means the runner does not append that turn's assistant message or tool results, and your code becomes responsible for keeping the conversation valid. Inside either block, two actions cause it: reassigning `runner.params[:messages]` and calling `feed_messages`. A `feed_messages` call placed between `next_message` calls does not take over, as in this pattern:

```ruby
runner.next_message
runner.feed_messages({role: "user", content: "Also check Toronto."})
runner.next_message
```